**I uploaded a .txt file that my Inference hooks rule should deny, and it sailed through. Is enforcement broken?**

The test file may be the problem: a plain text or code file might get no file check. Retest file checks (beta, Claude Enterprise) this way. Once you're enforcing, wait about a minute. Then, in a chat on claude.ai, upload one file of another type that your rules deny. Confirm that it's refused and that your AI security server's records show the deny.

If that file also goes through, look at **Recent errors**, your rules, **Enforce verdicts**, **Mode**, **Requests inspected (%)** and **Who is inspected**. For example, a deny blocks nothing in **Shadow mode**, and files outside the sampled percentage proceed uninspected.